**Running evals, splitting queries, rewriting my Agent Skill's description by hand... has anyone automated this?**

Yes. The `skill-creator` Skill automates the description optimization loop end-to-end. It is available at https://github.com/anthropics/skills/tree/main/skills/skill-creator.

It covers four jobs you would otherwise do yourself:

* It splits the eval set, your collection of test prompts labeled by whether they should trigger the skill.
* It evaluates trigger rates in parallel, a trigger rate being the fraction of runs in which the skill was invoked.
* It proposes improvements to the description using Claude.
* It generates a live HTML report that you can watch while it runs.